Armed with a search-and-replace script, the solo developer of a genealogy app set aside an evening to move the codebase to a newer Opus model on AWS. Claude Code can take over that migration. When working with Claude in Amazon Bedrock, which serves Claude on the `bedrock-mantle` endpoint, use the latest version of Claude Code. The upgrade is one terminal command:

```bash
claude update
```

With the newest release installed, the developer opens the genealogy project in Claude Code and enters a prompt such as this one, which asks it to move the project's code to the newer model:

```text
/claude-api migrate this project to the latest Claude Opus model
```